`api.requestedAccessTokenVersion: 2` on the app registration that represents the Claude API audience makes Microsoft Entra issue v2.0 tokens for Workload Identity Federation. An existing registration that you reuse with `requestedAccessTokenVersion` unset produces v1.0 tokens instead. To learn which one an Azure workload receives, decode a sample token and read its `ver` claim. The version affects the issuer URL and audience value that you register with Anthropic.